Agent Skills reach across Claude's agent products: the Claude API, Claude Code, claude.ai and Claude Managed Agents all offer them. A Skill bundles instructions, metadata and optional resources such as scripts or templates. What holds for Skills on the Claude API also holds on the cloud platforms that offer Skills, apart from exceptions in two areas, namely sharing scope (how custom Skills are shared) and each platform's own availability.